**How to move a Managed Agents workload from `cloud` to `self_hosted` without security gaps**

Switching a Claude Managed Agents environment from `cloud` to `self_hosted` moves tool execution into your container, and several duties move with it.

**Step 1: create the environment and its key.**

```python
client = anthropic.Anthropic()

environment = client.beta.environments.create(
    name="self-hosted", config={"type": "self_hosted"}
)
```

Open the environment's page in the Console and choose "Generate environment key". The resulting `sk-ant-oat01-...` value, stored as `ANTHROPIC_ENVIRONMENT_KEY`, opens this environment's work queue only. Such Console keys do not work on Claude Platform on AWS or Claude Models on Google Cloud (Anthropic managed).

**Step 2: authenticate both objects.** In Python, build the client with `AsyncAnthropic(auth_token=environment_key)` and also give `EnvironmentWorker`, the SDK's polling and tool-execution loop, `environment_key=`. TypeScript uses `authToken` and `environmentKey`.

**Step 3: take over the operations work.** You now harden the container, keep and rotate the environment key, run the tool process with least privilege, and handle log retention and redaction.

**Step 4: write egress rules.** The sandbox starts with no network restriction. Those rules leave `web_search` and `web_fetch` unaffected, since both run server-side. They answer to the agent toolset (`enabled`, `allowed_domains` / `blocked_domains`) and to the organization's web settings on the Console's Capabilities page.

**Step 5: plan for memory on your disks.** Anthropic continues to host attached memory stores and their version history, while the SDK worker keeps a working copy under `/mnt/memory/` for the session. The worker deletes it at teardown, but a killed worker leaves it in place, so arrange cleanup. Permissions and isolation among sessions on a shared filesystem are yours as well.